**The `peek()` step and its position in a `StreamResponse` pipeline**

`peek(messageAccumulator::accumulate)` is the first operation after `stream()` when a synchronous Anthropic Java SDK client both prints and accumulates a Claude response. It records each event in the `MessageAccumulator`, a helper that builds a `Message` from stream events. The two `flatMap` steps come later and narrow the stream to text deltas for printing. The example uses JDK 25 style output, and `createParams` is a `MessageCreateParams`.

```java
MessageAccumulator messageAccumulator = MessageAccumulator.create();

try (StreamResponse<RawMessageStreamEvent> streamResponse =
         client.messages().createStreaming(createParams)) {
    streamResponse.stream()
        .peek(messageAccumulator::accumulate)
        .flatMap(event -> event.contentBlockDelta().stream())
        .flatMap(deltaEvent -> deltaEvent.delta().text().stream())
        .forEach(textDelta -> IO.print(textDelta.text()));
}

Message message = messageAccumulator.message();
```